**"Durable journaling" came up in a design review of our Claude orchestration harness. What does a store need in order to qualify?**

Two properties. It must survive process restarts, and it must be safe under concurrent writers across machines. The term comes from hardening the orchestration mode example for the Claude API, a small Python program that fans tasks out to parallel subagents and runs each subagent through a journal kept in a local JSON file. For real workloads, a harness would typically replace that file with a store meeting both requirements. A candidate that only persists through restarts, or only handles writers on a single machine, covers part of the definition. The journaling pattern itself carries over unchanged; only the storage beneath it is swapped.